**Don't assume another bucket can simply be added**

Because Anthropic places a limit on the number of buckets, a migration plan for customer-owned storage should open with a conversation, not with the move itself. Consider a team whose Claude workspaces use a Google Cloud Storage bucket with Enterprise Frontier Safeguards (EFS, beta) and that wants a fresh bucket in its place. Before moving, the team talks to its Anthropic account team.